`subscribe(userId, RAW_DATA_TYPE_SHARE)` is the `IZoomSDKRenderer` call in the Zoom Meeting SDK for Windows that makes a renderer receive one participant's screen share frames. The partner-built Zoom plugin in Anthropic's knowledge-work-plugins repository shows it in its share capture example. Once the subscription succeeds, that example optionally writes the frames to disk by calling `enableFileOutput("share_capture.yuv")` on its renderer delegate.

```cpp
err = g_shareRenderer->subscribe(userId, RAW_DATA_TYPE_SHARE);
if (err == SDKERR_SUCCESS) {
    std::cout << "Subscribed to share from user " << userId << std::endl;

    // Optionally save to file
    g_shareDelegate->enableFileOutput("share_capture.yuv");
} else {
    std::cerr << "Failed to subscribe: " << err << std::endl;
}
```